**Four benefits of Claude's citations feature**

Claude's citations feature, which shows where information in an answer comes from and can be used with PDFs on Amazon Bedrock, offers PDF-based applications four benefits:

- **Verification:** users can check Claude's work by going back to the original document.
- **Confidence:** knowing where information comes from builds trust in AI responses.
- **Transparency:** the AI's reasoning process becomes visible and auditable.
- **Accuracy:** citations encourage more careful extraction of information.